An IT administrator at a university keeps a simple inventory of the tools that the economics department uses and the address each one talks to. A lecturer has just added a crypto research plugin to Claude, and the address column is empty.

The plugin is Blockworks, which brings crypto research and market data from Blockworks into Claude. Among its four parts, the one that shares the plugin's name, Blockworks, is the connector, and it connects to this host:

```
mcp.blockworks.com
```

That is the value for the administrator's address column. The plugin's other three parts are crypto-research, `/research` and crypto-analyst, all of which work with Blockworks data or documents.